**Command reference: the `/ai-inventory` skill**

**What it is.** `/ai-inventory` is a skill in the ai-governance-legal plugin of Anthropic's claude-for-legal GitHub repository. It tracks each AI system's EU AI Act role (provider, deployer, importer, distributor, authorized representative, product manufacturer) and risk tier (prohibited, high-risk, limited, minimal, GPAI, GPAI+systemic). Phrases that invoke it include "add an ai system", "classify this ai system" and "ai system registry".

**Arguments.**

```
[list | add | edit <id> | classify <id> | show <id>]
```

- `list`, or no argument at all, prints the inventory table.
- `add` starts the interview for a new system.
- `edit <id>` displays the current record, asks what should change, updates one field, confirms and writes.
- `classify <id>` takes an existing record through the walk-through that sets its role and tier.
- `show <id>` prints one record in full.

**Identifiers and storage.** Each `<id>` follows the pattern `sys-NNN`, with NNN being the next integer in the file when the system is added. Records live in `~/.claude/plugins/config/claude-for-legal/ai-governance-legal/ai-systems.yaml`, which Claude creates with an empty `systems:` list at the first `add` if the file isn't there yet.

**List output.** The table is compact and has eight columns. One of the skill's sample rows looks like this:

| ID | Name | Owner | Status | EU nexus | Role | Tier | Next review |
|---|---|---|---|---|---|---|---|
| sys-002 | Email drafting assistant | IT / Priya | in_production | no | deployer | limited | 2026-12-01 |

Beneath the table come counts by tier and the line "N systems flagged for review within 30 days." Claude also offers a full dashboard that can be filtered by status, tier, EU nexus or owner.